Every morning, a researcher named Grace picks Fable 5.1 in Claude Code, and every morning after that the session starts on her old model again. She finally reads the notice that follows her choice:

```text
Set model to Fable 5.1 for this session only · couldn't save it as your default: ~/.claude/settings.json can't be written (EROFS)
```

Choosing a model with `/model <name>`, or pressing `Enter` on it in the `/model` picker, saves it as the default in the user settings file, `~/.claude/settings.json`. Here that write failed. The switch itself did apply, so today's session runs on Fable 5.1. Her default is unchanged, which is why the next session begins on the old value.

The reason after the file path says what failed: either `can't be written (<code>)` or `isn't valid JSON`. Grace fixes that cause and then switches again.